# Removing tools, including MCP tools, from a subagent (Python Agent SDK)

Taking all MCP tools away from a subagent in the Python Agent SDK needs only the pattern `mcp__*`, which matches tools from any server. To drop a single server's tools, write `mcp__` followed by its name, either bare (`mcp__server`) or with a wildcard (`mcp__server__*`). Ordinary tool names work as entries too. All of these go in the optional `disallowedTools` list on `AgentDefinition`.

```python
from claude_agent_sdk import AgentDefinition

agent = AgentDefinition(
    description="Reviews code changes",
    prompt="You are a code reviewer.",
    disallowedTools=["mcp__server__*"],  # replace "server" with the server's name
)
```